Whether a user must approve an MCP server's headers helper script in Claude Desktop on 3P depends on where the setting comes from. An MDM profile, the local configuration file and the Enterprise Admin Console can all set it with no approval. Delivery from a bootstrap server waits for the user's approval, except when the bootstrap server's address was set by machine-scoped device management, and `trustBootstrapDelivery` can override that default behavior. Within a `managedMcpServers` entry, this rule covers both `headersHelper` and `headersHelperArgs`.